**Q: Who counts as an "Author" under the SIL Open Font License 1.1? Would someone who only wrote the docs qualify?**

A technical writer who contributed would qualify. The SIL Open Font License 1.1, included in THIRD_PARTY_NOTICES.md of Anthropic's anthropics/skills repository, defines "Author" as "any designer, engineer, programmer, technical writer or other person who contributed to the Font Software." Font Software means the files released and clearly marked under the license, which may include documentation, source files and build scripts. The definition turns on having contributed, and the phrase "or other person" extends it past the four roles it names.